**Hard gate or not: the professor decides**

Some law school clinics want a hard gate on student work, while others consider one overly prescriptive for their supervision structure. Anthropic's Claude for Law School Clinics plugin therefore leaves the matter configurable. At the light end, everything gets standard safeguard labels and supervision happens in case rounds and one-on-ones. The middle option uses configurable flags with informal review and no queue. The strictest holds client- or court-bound output in a logged formal review queue for professor approval. Professors pick among the three during the cold-start interview, the plugin's one-time setup.